Explicit breakpoints, where `cache_control` sits on a chosen content block, are the right tool for pre-warming the Claude prompt cache with a `max_tokens: 0` Messages API request. Mark the last block that the follow-up request will share, typically the system prompt or tool definitions. Automatic caching, the top-level `cache_control` field, is unsuitable here. It places the breakpoint on the last block, and in a pre-warm request that block is the placeholder user message.